For debugging and an audit trail, one-click email actions in Anthropic's email-agent demo write entries with `context.log()`; for intelligent processing they call `context.callAgent()`. Here `context` is the `ActionContext` passed to the action's handler function. Handlers should also tell the user in readable words whether they succeeded or failed, and always guard their operations with try-catch so that errors come back meaningful. These instructions to Claude are best practices of the action-creator skill in the claude-agent-sdk-demos repository.

```typescript
context.log(`Starting action: ${config.name}`);

const analysis = await context.callAgent({
  prompt: `Analyze this bug report: ${email.body}...`,
  maxTokens: 1000
});
```